**Do I have to hold an SSE connection open to read Managed Agents events? My job runs on a timer.**

Streaming is optional, because polling works too. For a Claude Managed Agents session (beta), a plain GET on the events path returns its events, and the `page` query parameter fetches the next page:

```bash
HEADERS=(
  -H "Content-Type: application/json"
  -H "x-api-key: $ANTHROPIC_API_KEY"
  -H "anthropic-version: 2026-10-21"
  -H "anthropic-beta: managed-agents-2026-04-01"
)

curl https://api.anthropic.com/v1/sessions/$SESSION_ID/events \
  "${HEADERS[@]}"

curl "https://api.anthropic.com/v1/sessions/$SESSION_ID/events?page=page_abc123" \
  "${HEADERS[@]}"
```

Here `page_abc123` is a placeholder value. The path is the one you POST user input to, and the GET method makes it a read. If you later want server-sent events, they come from `/v1/sessions/$SESSION_ID/events/stream`.